**Confirming that a served skill file matches what was advertised**

Before a host uses a file fetched from an MCP server as part of a skill, the raw byte count and the SHA-256 digest have to match the values listed for it, and a URI that is not listed may not be read at all. `SKILL.md` gets one more check: its parsed YAML frontmatter is compared with the entry's `frontmatter`, one field at a time. These are mandatory host duties in the MCP Skills extension for every skill whose entry includes a manifest, and the reference list is the retained manifest.